A `PostModelSwitch` hook in Claude Code (v2.1.251 or later) runs after the session's model changes and can hand Claude extra context in two ways. It can print plain text to stdout and exit with code 0, or it can return an `additionalContext` string in JSON output. Either way, Claude Code normally delivers the text with the next request after the switch. This configuration uses the stdout route for any Opus model:

```json
{
  "hooks": {
    "PostModelSwitch": [
      {
        "matcher": ".*opus.*",
        "hooks": [
          {
            "type": "command",
            "command": "echo 'On Opus, delegate implementation work to subagents and keep this conversation for planning and review.'"
          }
        ]
      }
    ]
  }
}
```